`ANTHROPIC_API_KEY` and `ANTHROPIC_AUTH_TOKEN` are environment variables that give `ant`, the Anthropic CLI for the Claude API, its credential. When either is exported, it overrides every stored profile, meaning the saved logins that `ant auth login` creates. From `ant` 2.17.0 there is one exception: a profile passed with `--profile` is not overridden. A stale value left in the shell is the most common authentication trap with this CLI. `ant` mentions the override in a note on stderr, and this command shows which credential source won:

```sh
ant auth status
```